**Handoff note: taking over our Kubernetes install of self-hosted Claude Managed Agents**

Our agents get their deployment tools from an internal Model Context Protocol (MCP) server, `mcp.internal.example.com`. Here is why the configuration looks the way it does.

*The certificate came first.* Our own certificate authority signed that host's certificate. The required order is to save the authority's certificate as `ca.pem`, give it to the Managed Agents server, and only afterward allow the host and apply that change. Our server values file had no `server.trustedCA.configMapName` back then, so I set it to `cma-trusted-ca` and ran:

```bash
kubectl -n cma-server create configmap cma-trusted-ca --from-file=ca.pem
```

The value is set now, so any further authority's certificate gets added to the `ca.pem` in that existing ConfigMap.

*The name appears in two lists.* It resolves to a private address in `10.0.0.0/8`, so the settings file lists it as both allowed and private, and the change was applied:

```yaml
mcp:
  allowed_hostnames:
    - mcp.internal.example.com
    - login.example.com
  private_hostnames:
    - mcp.internal.example.com
```

This is acceptable only because we control the name's DNS records. Anyone in control of them could aim our server at other private addresses in the network.

*Do not delete `login.example.com`.* The MCP server uses OAuth, and that entry is the exact hostname of its token endpoint. Remove it and the Managed Agents server can no longer refresh the access token, so agents lose access once the token expires.

*Tokens live in a vault credential of type `mcp_oauth`.* The server refuses that credential when it has neither an encryption key nor a secret manager. Kubernetes installs set the key, as Docker Compose installs do, so I did nothing extra.